A local marketplace source in Claude Code is a path given to `/plugin marketplace add`. The path can be relative or absolute, and it can point to a directory that holds `.claude-plugin/marketplace.json` or to the JSON file itself. Start a relative path with `./` or `../`, because Claude Code reads a bare `name/name` as a GitHub repository.

```text
/plugin marketplace add ./my-marketplace
```